**Organizations in Anthropic's Compliance API**

Anthropic's Compliance API works with a parent organization and the organizations that sit under it. A request to `GET /v1/compliance/organizations` returns the list of organizations under the parent organization, and a family of endpoints then describes a single organization chosen by an identifier in the path.

The first of these concerns people. `GET /v1/compliance/organizations/{org_uuid}/users` lists the current user members of the organization. A related endpoint, `GET /v1/compliance/organizations/{org_uuid}/user_preferences`, lists the personal preferences of those members. The preferences endpoint is in beta.

Compliance roles form a second group, also nested under the organization. `GET /v1/compliance/organizations/{org_uuid}/roles` lists the roles, `GET /v1/compliance/organizations/{org_uuid}/roles/{role_id}` gets a single role, and `GET /v1/compliance/organizations/{org_uuid}/roles/{role_id}/permissions` lists the permissions of that role. The three paths move from the whole set, to one member of the set, to the permissions attached to it.

The third group covers configuration. `GET /v1/compliance/organizations/{organization_id}/settings` retrieves the effective settings for the organization, and `GET /v1/compliance/organizations/{organization_id}/security_posture` gets the organization's security controls together with their current results.

The path parameter is not named the same way throughout. The users, preferences and roles endpoints write it as `{org_uuid}`, while the settings and security posture endpoints write it as `{organization_id}`. Every endpoint named here uses the GET method.